A sailing school's exam prep app reads PDF manuals and quotes its sources, and the developer fears a rewrite if the company changes clouds.

Most of what it needs travels. These are generally available (GA) on the Claude API, Claude Platform on AWS, Amazon Bedrock, Google Cloud Vertex AI and Microsoft Foundry:

- Messages, streaming and tool use
- PDF input, citations and search results content blocks
- adaptive thinking and effort, and extended thinking
- 1M context windows and token counting
- the client-implemented bash, text editor and memory tools

Bedrock needs an extra check. It serves Claude Fable 5.2, Claude Mythos 5.2, Claude Opus 5.6 and Claude Sonnet 5.6 on the `bedrock-runtime` endpoint only, and that endpoint's own limits apply to them. Token counting on Bedrock is unconfirmed for Claude Fable 5.2 and Claude Mythos 5.2, so the app should not rely on it there.